A developer on a genealogy app merges duplicate names, reruns her scores and finds that recall went down. Her first instinct is to rewrite the merging logic.

The Claude Cookbook knowledge graph guide explains this symptom. Its evaluation compares entity names with a gold set of hand-labeled answers, using `data/alias_map.json` to normalize variants to the gold names. Resolved recall, measured after entity resolution collapses variants into one canonical name, can drop when the resolver picks a verbose form that the alias map doesn't cover. "Neil Alden Armstrong" is the guide's example: a name that matched gold before resolution no longer matches afterward.

This is a scoring artifact, not a resolver bug, so the resolver can stay as it is. The fix is to extend `alias_map.json` whenever a canonical form appears that the scorer doesn't recognize.